Build Configuration Incrementally is a four-phase pattern for Claude Code slash commands in the interactive-commands reference of the plugin-dev plugin's command-development skill (anthropics/claude-plugins-official). Phase 1 asks for core settings with AskUserQuestion, the tool that presents questions with options, and saves them to `.claude/config-partial.yml`. Phase 2 reviews them with the user and explains which further settings each choice requires. Phase 3 asks detailed settings based on the Phase 1 answers and merges them. Phase 4 presents the complete configuration for final review.

```markdown
---
description: Incremental configuration builder
allowed-tools: AskUserQuestion, Write, Read
---
```